`Try again shortly.` closes two of the 503 messages from the Compliance API endpoints for local sessions, which run on users' machines: the one saying the index is unavailable and the one saying captured content is unavailable. Both get the same first response, a retry with exponential backoff that keeps the `page` cursor unchanged, because no data came back. They differ in outlook. The index error is transient, caused by load or a backend condition. The captured content error is only usually transient and can persist when a customer-managed encryption key is unusable.